Should a handler send another `user.message` after a Claude Managed Agents session goes idle? If the session paused at its budget, further messages return a 400 and only changing or removing the budget resumes it. Neither the webhook payload nor the retrieved session object says whether that is the case. List the session's events, find the latest `session.status_idle` event, and read its `stop_reason` field, which is where the cause of the stop is reported.